**Decision guide: does LetMeWatch fit the task?**

A few questions help decide whether LetMeWatch, a plugin in the Claude marketplace, matches a piece of work.

**Is the material a video file?** The plugin's skill, named letmewatch, is written for video files. According to its description, Claude should use it when the user wants a video file watched, reviewed or analyzed. A colleague's recording of a software bug is one case that fits, since bug reports are among the examples given.

**Does the type of video matter?** The skill's description offers four examples: screen recordings, bug reports, tutorials and demos. The marketplace listing is broader. After naming screen recordings, bug reports and tutorials, it says that the plugin lets Claude analyze "any video content."

**How is the video processed?** Both the listing and the skill describe the same approach. Key frames, meaning still images taken from the video, are extracted using scene detection. The listing sums up the purpose as giving Claude "eyes for video."

**What comes with the plugin?** Besides the letmewatch skill, LetMeWatch includes three slash commands, which are commands named with a leading forward slash: `/video`, `/video-dir` and `/video-last`.

**Which name refers to what?** LetMeWatch, with capitals, is the plugin as it appears in the marketplace. The lowercase letmewatch is the skill inside it. The slash commands carry neither name, and each of the three begins with `/video`.